A property management firm runs a tenant chatbot on the Claude Messages API. Its house rules page covers pets, parking and quiet hours, and the developer has been sending each topic as a separate result with the same URL pasted three times.

One `search_result` content block can carry all three topics. This block hands Claude your own retrieved content with a `source` and a `title`, and its `content` field is an array that accepts several text blocks. The page keeps one identity while its passages stay separate:

```json
{
  "type": "search_result",
  "source": "https://example.com/house-rules",
  "title": "House Rules",
  "content": [
    {"type": "text", "text": "Pets: Two pets are allowed per unit."},
    {"type": "text", "text": "Parking: Each unit has one assigned space."},
    {"type": "text", "text": "Quiet hours: 10 pm to 7 am."}
  ],
  "citations": {"enabled": true}
}
```

Citations are disabled by default for search results, so the `citations` setting has to be present for `claude-opus-5-6` to cite these passages. Every search result in the request must use the same setting, or the request returns an error.